Months before her hospital system changed anything about HIPAA, an Owner had switched on the speed option that developers asked for in Claude Code. Now the Claude Enterprise organization has applied the HIPAA configuration, which brings Claude Code (local mode) and Cowork (local mode) under its Business Associate Agreement (BAA) with Anthropic, and she assumes that option was either disabled or brought under the agreement.

Neither happened. The option is fast mode in Claude Code, a research preview. It is off until an Owner turns it on in **Organization settings > Claude Code**, and applying the HIPAA configuration doesn't change that setting, so it remains on in her organization. The BAA doesn't cover fast mode, which means protected health information (PHI) must be kept out of it. She should check the setting on that page and either turn fast mode off or tell developers not to use it with PHI.